**Display-only prompt text and agent transcripts in a mod**

A Claude Code mod sometimes needs to draw words in the prompt box while keeping them out of both the draft and the prompt that gets submitted. The prompt decoration for that purpose is `virtualText`. Another need is putting an agent's transcript in the main view when you ask for it, which a mod does with this call:

```js
$.ui.view({ agentId })
```

Returning from that transcript takes the same function with an empty object, `$.ui.view({})`. Both capabilities were added on October 14, 2026, in Claude Code 2.1.300.